The live QuickBooks MCP connector is the first thing that the tax-season-organizer skill in Anthropic's small-business plugin tries for vendor-level payment records. Individual payee records with name, amount and account category are used directly. If only category-level totals come back, such as "Contract labor: USD 7,500" with no payee breakdown, the skill asks the user to export a Transaction List by Vendor report and upload the CSV. The path it gives is QuickBooks → Reports → Expenses → Transaction List by Vendor, filtered to the tax year.